**Decision guide: choosing the primary efficacy model in the clinical-trial-protocol skill**

In the clinical-trial-protocol skill from Anthropic's anthropics/healthcare repository, the scale of the primary endpoint decides which model the drafted protocol specifies in subsection 9.4.2.

*Is the endpoint continuous?* Use analysis of covariance (ANCOVA):

```
Y = Treatment + Baseline_Value + Age + Sex + [Stratification_Factors] + Error
```

Report least squares means, the difference between treatments, a 95% confidence interval (CI), a two-sided p-value and the effect size.

*Is it binary?* Use logistic regression:

```
logit(P[success]) = Intercept + Treatment + [Covariates]
```

Report the odds ratio with 95% CI, a Wald or likelihood ratio p-value, the risk difference and the relative risk. A chi-square test is the alternative, with Fisher's exact test used if counts are below 5.

*Is it time-to-event?* Use Cox regression:

```
h(t) = h0(t) × exp(Treatment + [Covariates])
```

Report the hazard ratio with 95% CI, the p-value, Kaplan-Meier curves, a log-rank test and the median time-to-event. Check the proportional hazards assumption with Schoenfeld residuals.

*Which covariates are fixed in advance?* The skill's general approach pre-specifies age, sex, the baseline value of the primary endpoint and stratification factors, with room for other relevant covariates.

*What if an assumption fails?* Normality is examined with the Shapiro-Wilk test and Q-Q plots, homogeneity of variance with Levene's test, and proportional hazards with Schoenfeld residuals. Where an assumption is violated, the protocol turns to transformations or nonparametric tests.

Protocols generated by the skill are preliminary and do not replace review by a professional biostatistician.